Every morning an analyst opens Claude Code and sees the same message about a model that her Google Cloud project can't use. The session works anyway, and she has learned to scroll past it.

The message comes from the startup model check on Google Cloud's Agent Platform (formerly Vertex AI). She hasn't pinned a model, and the default one isn't available in her project. Claude Code therefore shows a notice and runs that session on an earlier model version, or on a Sonnet model if no Opus version is available.

There are two ways to stop the notice. She can enable the model that it names, or she can pin a version of that model by setting its `ANTHROPIC_DEFAULT_*_MODEL` variable. For a notice about Opus, the pin looks like this:

```bash
export ANTHROPIC_DEFAULT_OPUS_MODEL='claude-opus-4-8'
```